**Context editing: a check before switching to Claude Opus 5.6**

Agents that use context editing need one extra verification when their Messages API code moves to `claude-opus-5-6`: confirm that the agent saves tool results. The check covers nine starting models. Seven are Opus models: Claude Opus 5.5, Opus 5, Opus 4.8, Opus 4.7, Opus 4.6, Opus 4.5 and Opus 4.1. The other two are Claude Sonnet 5.5 and Claude Sonnet 5. Claude Sonnet 5.6 is the one starting model for which the step isn't listed. An agent that doesn't use context editing falls outside the condition.